**What are the fallback values for unrecognized enums in Inference hooks frames? Writing my default branches.**

For an AI security server, the HTTPS service that returns verdicts for Inference hooks in Claude Enterprise organizations, four cases have defined fallbacks:

| What you don't recognize | Treat it as |
| --- | --- |
| A `source.client` value | `null` |
| A `reason` value | `null` |
| The `type` of a `sensitivity_labels` object | `not_checked` |
| The `type` of a `content` object | `not_sent` |

The protocol grows over time, so new values can appear in a frame, the request body Anthropic sends you. Apply the fallback, carry on with the fields you know, and still return a verdict rather than rejecting the request.